**Pagespool's Minecraft city plugin has a "Verified" badge. That means Anthropic confirmed who the developer is, right?**

Yes. Real City Map Design for Minecraft, made by Pagespool, carries the Verified developer tier on the Claude marketplace. The marketplace explains the tier this way: "Verified plugins come from developers whose identity Anthropic has verified." The stated meaning of the badge therefore concerns the identity of the developer. It should be read alongside the plugin's own disclaimer, which says the plugin is not an official Minecraft product and has no approval from, or association with, Mojang or Microsoft.